**The setup component's certificate authority in release 3.0.0**

The setup component of the Claude Enterprise MCP tunnel stack ran from the proxy image `tunnel-gateway` in release 3.0.0, published December 15, 2026. When it created a certificate authority (CA), that CA used ECDSA P-384. The statement covers a CA that the setup component itself creates, and it was made for release 3.0.0.